For a tutoring app that runs students' code exercises through an agent, a Python developer needs a long-running loop that waits for new sessions and starts a container for each.

The Python SDK's poller for self-hosted Claude Managed Agents (beta) provides that loop. The environment key, read from `ANTHROPIC_ENVIRONMENT_KEY` on the host, is used twice: as the client's `auth_token` and as an argument to the poller. Every item yielded is a `BetaSelfHostedWork`, a claimed work item.

```python
import asyncio
import os

from anthropic import AsyncAnthropic
from anthropic.types.beta.environments import BetaSelfHostedWork


async def launch_container(work: BetaSelfHostedWork) -> None:
    print(f"claimed session {work.data.id}")
    # Launch the sandbox here.


async def main() -> None:
    environment_key = os.environ["ANTHROPIC_ENVIRONMENT_KEY"]
    environment_id = os.environ["ANTHROPIC_ENVIRONMENT_ID"]
    async with AsyncAnthropic(auth_token=environment_key) as client:
        async for work in client.beta.environments.work.poller(
            environment_id=environment_id,
            environment_key=environment_key,
            auto_stop=False,
        ):
            await launch_container(work)


asyncio.run(main())
```

She fills in `launch_container` with her own launcher. `auto_stop=False` is there because the launched sandbox owns the stop call.